**Troubleshooting: a Security posture result differs from what you expected**

This entry covers the Claude Compliance API endpoint `GET /v1/compliance/organizations/{organization_id}/security_posture`, which returns an entry for most of an organization's security controls. Each entry carries a `status`, a `rating`, a `current_value`, and an `attestation` field holding the control's Security posture attestation or `null`.

*Symptom: a setting was just changed, but the response shows the old value.*
Recent edits can lag. The endpoint might not reflect a change made within the past few minutes, so request the result again later before concluding that the edit failed.

*Symptom: a control's result changed, and no administrator touched a setting.*
This can be normal. A result can shift without any settings change, for instance when an end date is reached or when Anthropic revises the value it recommends.

*Symptom: a control had an accepted risk, and the accepted risk no longer applies.*
Compare the text of `current_value` with a response you saved earlier. When Anthropic rewords a current value, an accepted risk on that value is not in effect. This matters for counting, because the `passed` rating includes controls with an accepted risk in effect, shown by the statuses `failed_check_accepted_risk` and `attested_accepted_risk`.

*Suspicion: our polling script ended the attestation.*
Rule this out. Calling the endpoint never ends an attestation, however often the script runs, so look at the other causes in this entry.